**What belongs in a Claude project: three kinds of ongoing work**

A project in Claude is a self-contained workspace with its own chat history, instructions and knowledge base. The knowledge base is the set of uploaded documents that Claude references in every chat within that project. Three common uses show how the contents change with the job.

A Q4 product launch project holds product specs, a competitive analysis and notes from messaging brainstorms. With those files uploaded, Claude has the launch context available whenever someone in the project asks a question or requests a document draft.

A research support project brings competitive reviews, user research data and customer feedback into one place. Claude can then help synthesize across those sources, draft reports and keep its recommendations consistent with one another.

An event planning workspace collects venue contracts, speaker bios and attendee data. From that material Claude can help produce run-of-show documents, communications to attendees and post-event reports, all staying consistent with the event's theme.

Each of these examples centers on one purpose, and that reflects a recommended habit for Claude projects: start focused, then expand. A project works better when it begins with a specific use case than when it tries to cover everything at once, and more content can be added as the work grows. Grouping matters too. When related files sit in the same project, such as the launch specs next to the competitive analysis, or the speaker bios next to the attendee data, Claude is better able to draw connections between them.